`openshell-prover` is NVIDIA OpenShell's own prover, and it makes the decision in every proof that the `openshell-policy` quickstart (anthropics/claude-quickstarts) performs. The quickstart's `agentpolicy` tool runs the proofs and relies on it. The prover is a solver that reasons over two policies together: the one being checked and the ceiling, the signed maximum of network access for a kind of agent. Its answer therefore covers every request the policy could allow, not just those a test author thought of.